The `stats()` method on `client.beta.environments.work` in the Anthropic Python SDK needs one argument, the environment ID. It returns the queue state of a self-hosted Claude Managed Agents environment (beta), with `depth` (items waiting to be claimed) and `pending` (claimed, not yet acknowledged) available as attributes. Run it from monitoring tooling outside the worker host.

```python
import os

import anthropic

client = anthropic.Anthropic()

stats = client.beta.environments.work.stats(os.environ["ANTHROPIC_ENVIRONMENT_ID"])
print(f"depth={stats.depth} pending={stats.pending}")
```